**Apart from speed, how does building with agents differ from traditional development, according to Anthropic's 2026 Agentic Coding Trends Report?**

Four key differences separate the traditional software development lifecycle (SDLC) from the agentic one in that report. Work that moved through sequential handoffs moves in a fluid agent flow. Where a human coded everything, the human now guides and the agent executes. Documentation, an afterthought in the traditional SDLC, is generated inline in the agentic version. Finally, manual incident response gives way to agent-assisted remediation. Anthropic presents these contrasts alongside its stage-by-stage comparison of the two lifecycles.